Twelve minutes into an integration test, an agent's prompt cache may already be gone, since the default duration is only 5 minutes. This situation matters for Claude Opus 5.6, which can be more inclined to launch long commands and tests. For workloads whose commands run past the 5-minute mark, the recommended setting is the 1-hour cache duration. It carries pricier cache writes, so a developer should pick whichever duration fits how the application actually runs.